**Is Claude's prompt caching still a beta feature? I've heard both yes and no.**

Both answers can be right, because the status depends on which API you call. On the Claude API, Claude Platform on AWS, and Claude Models on Google Cloud (Anthropic managed), prompt caching has these statuses:

| API | Status | Models |
| --- | --- | --- |
| Messages API | Available | All models |
| Managed Agents | Beta | All models |

A colleague calling the Messages API on any of those three platforms is therefore using an Available feature and opts in with `cache_control`. Someone running Managed Agents on them is using prompt caching in Beta, where it is always on. Model choice doesn't change either status.